**Reference card: OpenTelemetry classes in the Anthropic Java SDK**

Four classes configure OpenTelemetry tracing of Claude API calls in the Anthropic Java SDK. Two shape a whole client, and two shape a single request.

| Import | Scope | Role |
|---|---|---|
| `com.anthropic.core.opentelemetry.OpenTelemetryOptions` | Client | Holds the tracer provider and the nested `traces` options |
| `com.anthropic.core.opentelemetry.OpenTelemetryContentMode` | Client | Supplies the content mode value, such as `CONTENT` |
| `com.anthropic.core.RequestOptions` | One call | Second argument of `client.messages().create(...)` |
| `com.anthropic.core.opentelemetry.OpenTelemetryRequestOptions` | One call | Carries the conversation ID |

**Client scope.** The builder from `AnthropicOkHttpClient.builder()` has an `openTelemetry(...)` method that takes a built `OpenTelemetryOptions`, or `false` to switch tracing off for that client. On the options builder, `.tracerProvider(tracerProvider)` gives this client a particular tracer provider, the OpenTelemetry object that spans come from. The content mode is one level deeper, inside `traces`.

```java
var envOptions = OpenTelemetryOptions.fromEnv();
var client = AnthropicOkHttpClient.builder()
    .fromEnv()
    .openTelemetry(envOptions.toBuilder()
        .tracerProvider(tracerProvider)
        .traces(envOptions.traces().toBuilder()
            .contentMode(OpenTelemetryContentMode.CONTENT)
            .build())
        .build())
    .build();

var quietClient = AnthropicOkHttpClient.builder().fromEnv().openTelemetry(false).build();
```

**Call scope.** A conversation ID travels in the request options of one call, so each `create` call that needs one supplies it. `RequestOptions.builder()` has its own `openTelemetry(...)` method, which takes an `OpenTelemetryRequestOptions` here.

```java
var message = client.messages().create(params, RequestOptions.builder()
    .openTelemetry(OpenTelemetryRequestOptions.builder().conversationId("conv_42").build())
    .build());
```